**Cleanup code with nothing to clean up**

An engineer on a ski-resort staffing tool plans two handlers for moments when the agent asks a stronger model for guidance: one that detects the tool call, and one that closes the leftover thread. Neither is needed with the advisor in Claude Managed Agents (beta; advisor models aren't available on Amazon Bedrock).

The platform spawns each consultation as a thread named `anthropic.advisor` and composes the input itself. A consultation therefore emits no `agent.tool_use` event, and no `agent.thread_message_sent` event appears on the session's event stream. Watch the thread events, which typically come in this order:

1. `session.thread_created`
2. `session.thread_status_running`
3. `agent.thread_message_received` (the advice)
4. `session.thread_status_idle` with `stop_reason: end_turn`
5. `session.thread_status_terminated`

The thread terminates itself when the consultation completes. The advice may arrive later than events 4 and 5.